One reply in a wine-pairing app for iPhone failed during testing, and the developer is listing every party the request might have passed through. Since the call is made with `LanguageModelSession`, an Apple API, he has written down "Apple relay server" as the first suspect.

He can cross that entry out. The app reaches Claude through Claude for Foundation Models, the beta Swift package that plugs Claude into Apple's Foundation Models framework on the OS 27 betas. Its requests travel straight from the app to the Claude API. Apple has no place in the request path, and it sees neither the prompts the app sends nor the responses Claude returns.

A team can choose to add a hop of its own: setting the `auth:` parameter to `.proxied` routes requests through the team's back end. That server belongs to the developer, and Apple stays out of the path.